When a quote can start from an earlier part's CAD model, that earlier model must stay untouched. The `rfq-to-quote` skill in Claude for Manufacturing, Anthropic's plugin, calls this route path B of step 7, its design step. Claude opens the existing model, makes the changes and saves them as a new document, with overwriting ruled out. The file that spells out this sequence, and that the skill loads for path B, is `../design-space-explore/reference/adapt-prior-model.md`.